The scope `read:compliance_org_settings` was the requirement for Get effective organization settings (`GET /v1/compliance/organizations/{org_uuid}/settings`) in Anthropic's Compliance API before June 30, 2026. It has since been retired, and key creation no longer lets you select or grant it. A Compliance Access Key that carries this scope and nothing else is turned away with 403 Forbidden. The remedy is a new Compliance Access Key created with `read:compliance_org_data`, the scope the endpoint now requires.